**Our cloud admin asks which permission to grant, but the 403 only says `Permission 'UNKNOWN' denied`. This is Claude Models on Google Cloud (Anthropic managed). What do I tell her?**

Tell her there's nothing to grant. Google Cloud checks each request on this platform before passing it to Anthropic, and that particular message means Google Cloud doesn't offer the route you requested. No IAM role fixes it, however broad. Look at the path of the request your code sends, since that is where the problem lies.

Your admin's help matters for other 403s on this platform. For those, verify that `claude.googleapis.com` is enabled on the project and that the caller's IAM role allows the request.